The Branch A fallback in the `tres-invoice-bill-matching` skill (TRES Finance plugin for Claude Code) runs when the user started from a transaction hash and the backend returned zero invoice suggestions, and it always runs for bills. It queries `erpInvoices` for inflows or `erpBills` for outflows. Results are limited to amounts within ±20% of the sub-transaction's fiat value and to this date window:

```
dateCreated_Range = [tx.timestamp − 60d, tx.timestamp]
```

The skill's reasoning is that bills and invoices are issued at or before the payment, never after.